Centralized management for Claude allows a company to connect more than one identity provider. The feature, in beta since November 5, 2026, gives the parent organization, which represents the company across its Claude Enterprise and Claude Platform organizations, an admin console at admin.claude.com where single sign-on and directory sync (SCIM) are managed once.